Destroying or replacing an Amazon Bedrock memory store through Terraform deletes that container of agent memories, so the Anthropic Terraform provider refuses both operations by default. To allow one, the safeguard has to be switched off and that change applied before the destroy or replacement is attempted. The switch is the `deletion_protection` argument of `anthropic_beta_bedrock_memory_store`: it defaults to `true`, and `deletion_protection = false` lifts the refusal once applied.